`_text_result` is a helper in the shared tool library of Anthropic's agent-sdk-workshop. It builds the return value that a Python function under the Agent SDK's `@tool` decorator must produce there: a dict whose `content` key holds a list with a text item.

```python
{"content": [{"type": "text", "text": "..."}]}
```

A tool passes its output string to the helper and returns what comes back:

```python
return _text_result(
    f"[MOCK] Would have posted to #{channel}:\n{message}"
)
```